**Extra input tokens and model requests in a session**

Token use in a Claude Managed Agents (beta) session can grow in two ways when the agent runs its tool calls through scripts. Each model request carries the definitions of two server-provided tools, a script starter and a wait tool, as input tokens. Each piece of script output can also lead to another model request in which the agent reads it. These costs come with enabling `async_tools` at session creation.